**Does Anthropic's BAA treat account-level data, like our invoices or a teammate's phone number, as patient data?**

No. Under Anthropic's Business Associate Agreement (BAA) for HIPAA-ready Claude API access, four kinds of fields are not expected to contain protected health information (PHI): workspace names, user information (name, email, phone number), billing data, and support tickets.

Your invoices fall under billing data and your teammate's number under user information, so neither is expected to hold PHI. Because the BAA doesn't expect PHI in these fields, keep patient details out of them, including the free text of a support ticket or a workspace name. On the Claude API, PHI typically appears in prompts, responses, attached files, and the file names or metadata associated with message content.